**Strands Agents and Amazon Bedrock AgentCore compared**

Anthropic's financial services guide to building autonomous AI agents presents Strands Agents and Amazon Bedrock AgentCore as two supports for agent development on AWS. They address different stages of the work.

| | Strands Agents | Amazon Bedrock AgentCore |
|---|---|---|
| What it is | An open source SDK (software development kit) | A set of purpose-built services and tools |
| Stage | Building Claude-powered autonomous agents | Deploying agents in production |
| What it is meant to remove | Boilerplate code | Management of complex agent infrastructure |

Strands Agents speeds up construction. By eliminating boilerplate code, it leaves teams to concentrate on business logic. The guide says its model-driven architecture is a particularly good fit for financial analysis, where requirements evolve rapidly with market conditions. Teams can adjust agent behavior for new regulations, market conditions or investment strategies, and they can do so without rebuilding infrastructure.

AgentCore handles dynamic agent workloads. Its capabilities include secure identity management, memory, code interpretation, web automation, gateway and observability, which are intended to work together so that an institution does not have to manage complex agent infrastructure.

The guide makes two further claims about AgentCore. Complete session isolation, it says, ensures that agents handling different clients' data never intersect. Integration with existing identity providers, it adds, enables automated permission management aligned with institutional access controls.